# Filtering `Get-ChildItem -LiteralPath` results in Claude Code on Windows PowerShell 5.1

`Where-Object` is the filter to request when Claude narrows a `Get-ChildItem -LiteralPath` listing under Windows PowerShell 5.1, because that version disregards `-Include` and `-Exclude` there. Claude Code flags the problem with this message:

```
Windows PowerShell 5.1 ignores -Include and -Exclude in Get-ChildItem -LiteralPath
```

After seeing it, tell Claude to switch its filtering to `Where-Object`.